**`failed` result for a stopped async tool call: what order do the parts of `content` go in?**

There are three parts when you end an async tool call early on the Claude API. Start with whatever identifies the work, such as the job ID. Follow with any output that your application hasn't sent to Claude yet. Finish with this exact closing text: `This tool call was stopped before it finished. Its outcome is unknown.`

For a test job with one unsent failure line, `content` could read:

```text
Job 12: FAILED test_login. This tool call was stopped before it finished. Its outcome is unknown.
```

With no unsent output, the identifier is followed directly by the closing text. Remember that this result only tells Claude the call has ended; stopping the job is up to your code.